To save money, a developer of an investor-report reader runs a cheaper model and lets it ask a stronger one for help. The logs show it asking on almost every chart, and the bill has gone up.

This design is an advisor pairing: an executor model does the task and consults an advisor model. When consults fire on most tasks, the pairing can cost more than using the stronger model directly. In Anthropic's Chartography chart-reading runs on Claude Managed Agents, a low-effort Claude Opus 5 executor consulted a Claude Fable 5.1 advisor on 88% of tasks and scored 65.0 at $0.47 USD a chart. Claude Fable 5.1 alone at `medium` scored 67.5, equal within run-to-run noise, and the pairing cost about 1.8 times as much per task. The developer should measure the consult rate and price the stronger model alone.